The last message yielded by the SDK tool runner (beta) for the Claude API is the final response, because iteration ends when Claude stops calling tools. Most SDKs add a one-shot variant that runs the loop to its end: `runner.until_done()`, `runner.runUntilDone()` or `RunToCompletion()`. One exception concerns `pause_turn`: Python releases before `anthropic` 1.1.0 and TypeScript releases before `@anthropic-ai/sdk` 0.121.0 end the runner on a paused turn and return it as the final message, with no error.